**Our tokens are short-lived, and I've been telling staff to quit and reopen Claude Desktop when theirs runs out. Is that really necessary?**

Relaunching isn't needed when Claude Desktop on 3P gets its inference token from a credential helper, the executable configured in `inferenceCredentialHelper`. Before each turn, the app looks at the expiry of the cached credential. If the credential has expired or is close to expiring, the app runs the helper again first and then sends the turn. The user sees no sign-in prompt and doesn't restart anything.

One exception applies: this per-turn check is skipped when `inferenceCredentialHelperTtlSec`, the cache time in seconds, is 120 or less. The default of 3600 keeps the check active.